The `k12-lesson-plan-creation` skill in Anthropic's anthropics/k12-teacher-skills repository lists three non-negotiables for K–2 science lessons. Phenomena must be directly observable, which excludes abstract explanations and videos of distant phenomena as the primary hook. Investigation comes before explanation: students collect data first, and the teacher does not explain the phenomenon beforehand. Models are the primary representation, meaning drawings that show mechanism and are not just illustration.